**Old and new session rules in the Claude Enterprise Analytics API, compared**

The Claude Enterprise Analytics API reports sessions for chats in Chat and Cowork unified, and a rule decides when a chat counts as a session. Anthropic's Claude changelog entry of Nov 20, 2026, written for IT and admins on Enterprise accounts, announced a new rule and said that it was rolling out gradually.

| | Old rule | New rule (announced Nov 20, 2026) |
|---|---|---|
| What makes a chat count as a session | The chat moved into a Cowork cloud sandbox, where Claude runs code | Claude successfully runs a Bash command, or creates or edits a file, in that chat |
| When counting begins | After the move into the sandbox | The first time on a given UTC day that one of those actions happens |
| How far counting extends | Later days were included | It stops when that UTC day ends |

The old rule turned on where the chat had gone: after entering the sandbox, it counted as a session on later days too. The new rule turns on what Claude does in the chat on each UTC day, and the action has to succeed for a Bash command to qualify.

Two limits apply to anyone comparing figures across the change. Activity from before a chat's switch isn't recounted under the new rule. The API also doesn't say whether the old rule or the new rule counted a particular chat.